`generate_tool_call_response()`, `generateToolResponse()` and `runner.params[:messages]` are the three access points for reading tool results before Claude receives them in the tool runner, a beta helper in Anthropic's Claude API SDKs that executes the tools Claude calls. The first is a method on the Python runner and the second a method on the TypeScript runner. The third is Ruby's message history, whose last entry holds the turn's results. No comparable hook is currently exposed by the C#, Go, Java or PHP runners. Rust ships no tool runner and relies on the manual loop, where your own code handles tool calls and results.